**Q: As an admin I worry that one developer's malformed settings file stops Claude Code from deleting old transcripts. Can I keep cleanup running anyway?**

Set `cleanupPeriodDays` in managed settings. Claude Code's retention cleanup sweep deletes session transcripts and other application data older than that setting, and it pauses when it can't safely determine the period. A managed value removes that doubt: it pins the retention period, and the sweep goes ahead even if a settings file in a lower-priority scope is broken or invalid.

To see whether the sweep ran on a machine, read the `claude_code.retention_sweep` OpenTelemetry event in your telemetry backend (Claude Code v2.1.227 or later). A `result` of `"complete"` shows that it did.